**Deleting a `[Pasted text #N]` placeholder in Claude Code**

The `[Pasted text #N]` placeholder, which stands in for a collapsed large paste in the Claude Code prompt, is removed whole when certain deletions reach inside it. Those deletions are word or line shortcuts such as `Ctrl+W` or `Ctrl+K`, and vim deletes through an `f`/`t` motion such as `df]`. To restore the placeholder, paste the deletion back. Use `Ctrl+Y` after a word or line shortcut, and `p` in NORMAL mode after a vim delete.